**Where exactly in the request does a user's "wait, use the other file" go when Claude Sonnet 5.5 is in the middle of a tool loop?**

It goes in a user turn. Take the user message that carries your `tool_result` blocks and append the person's words as a text block after the last `tool_result`. With two tool results, that message's content runs in this order:

1. first `tool_result` block
2. second `tool_result` block
3. text block: "wait, use the other file"

Never put the user's text inside a `tool_result` block. Claude Sonnet 5.5 is trained to resist malicious instructions arriving through tool results, and that placement is the one it most often misreads as prompt injection.